`tool_name_safe` is an attribute of the `claude_code.tool` span in Claude Code's OpenTelemetry traces (beta), available in Claude Code v2.1.268 or later. It is a version of `tool_name` that contains no user-chosen names. Built-in tool names pass through verbatim. Tools from MCP (Model Context Protocol) servers are reported as `mcp_other`, with one exception: tool names that match a few fixed shapes, such as `playwright` tools named `browser_*`, also pass through verbatim.